`/legal-clinic:memo` is the command that invokes the `memo` skill in Anthropic's legal-clinic plugin, part of the anthropics/claude-for-legal GitHub repository. The skill builds a scaffold for a law student's case analysis memo. It accepts one optional argument, a specific issue to focus on, which its metadata shows as `argument-hint: "[optional: specific issue to focus]"`. The bare command also works:

```
/legal-clinic:memo
```